**A colleague wrote `"code_execution_20260521"` in a tool's `allowed_callers`, but our requests still send the `code_execution_20260120` tool. Will that mismatch stop Claude's code from reaching the tool?**

It won't. For programmatic tool calling on the Claude API, where Claude's code in a code execution container calls your tools, `allowed_callers` accepts both `"code_execution_20260120"` and `"code_execution_20260521"`, and the two are interchangeable. A request using either code execution tool version satisfies a tool that lists either caller.

Your combination works, and so does the opposite one: a tool listing `"code_execution_20260120"` is satisfied by a request that uses `code_execution_20260521`. One thing stays fixed in responses: the `caller` on a programmatic `tool_use` block is always tagged `code_execution_20260120`, whichever version the request declared.